# How to Delete a Telemetry Destination with curl on the Claude API

These steps remove a telemetry destination, a target that the Claude API sends spans to, using `api.anthropic.com` and an API key.

**1. Identify the destination.** The endpoint has a single path parameter, `destination_id`. It is a string, and destination IDs look like `tdst_...`. Store the ID in the shell variable `DESTINATION_ID`.

**2. Check the ID and save what you need.** There is no way back from this call: after deletion the destination can't be restored, read, or listed. Record any details you want to keep before going on.

**3. Send the request.** The key in `ANTHROPIC_API_KEY` goes in the `Authorization` header as a Bearer token.

```bash
curl https://api.anthropic.com/v1/organizations/telemetry_destinations/$DESTINATION_ID \
    -X DELETE \
    -H 'anthropic-version: 2026-10-21' \
    -H "Authorization: Bearer $ANTHROPIC_API_KEY"
```

The `anthropic-version` header takes a string and is optional on this endpoint. The command above sets it to `2026-10-21`.

**4. Read the confirmation.** A successful call returns status 200 with a `DeletedTelemetryDestination` object:

```json
{
  "telemetry_destination_id": "telemetry_destination_id",
  "type": "telemetry_destination_deleted"
}
```

Confirm that `type` reads `telemetry_destination_deleted` and that `telemetry_destination_id` matches the `tdst_...` value you placed in the URL.